**A month with 1,750 hours of sandbox time**

An organization accumulates 1,750 container hours in one month by having Claude run data scripts in Anthropic's sandbox, in requests without `web_search_20260209`, `web_fetch_20260209` or later versions. The first 1,550 hours cost nothing. The remaining 200 are charged at $0.05 USD per hour, per container, which comes to $10, separate from token costs. The uncharged portion is the monthly free allowance that the Claude API's code execution tool grants each organization.